**Finding out where a Claude Code marketplace comes from**

Before you install a Claude Code plugin, check the origin of the catalog that offers it, which Claude Code calls a marketplace. A marketplace's name doesn't tell you what each of its plugins does, and knowing the origin lets you open the repository and read the plugin's files. Each marketplace was added from a location such as a directory or a GitHub repository, and the shell command that shows these locations is:

```bash
claude plugin marketplace list
```